**I've been burned before by tools that make up their own definition of a metric. Does Analytics Agent just invent a formula for something like "active users"?**

It starts from your team's definition. According to its Claude marketplace listing, the Analytics Agent plugin "looks for the rule your team already uses," meaning the existing way your team calculates a given number. It searches three places for that rule: your dashboards, your models and your SQL files. A fourth place, past queries, is conditional. The plugin looks there only if you agree. For a metric such as active users, then, it would check whether a dashboard, model or SQL file already holds the calculation, and it would consult your earlier queries as well once you had consented.